A dairy's developer wrote an AWS Lambda function with a tool for logging milk deliveries and wants to know what the agent will call it. The short name from the function's own code is only part of the answer.

With Claude Managed Agents, in beta on Amazon Bedrock, MCP tools reach an agent through Amazon Bedrock AgentCore Gateway, and the gateway sets their names. Whatever sits behind the gateway is a target: an AWS Lambda function like the dairy's, for example, or your own MCP server. The pattern joins target and tool with three underscores:

```
<target>___<tool>
```

A tool `log_delivery` on a target named `dairy` becomes `dairy___log_delivery`. That full name is the one to use in the MCP toolset's `configs` (C#, Go: `Configs`), the per-tool entries. Copy it from the gateway's tool list, because an entry applies only with the exact name.